Which files will change, in what order the work proceeds, and which tests prove the result: an engineer can get all three written down before implementation begins. The way to do so is to give Claude the `intent.md` and `spec.md` documents and ask for an implementation plan covering those points. Claude Academy's AI-native SDLC playbook places this request at the start of a session in Claude Code plan mode.